To report content, block it or have it removed from Claude, a person can start with the Claude Help Center article "Report, block, and remove content from Claude". Reporting a vulnerability is a different topic with its own article, "Public vulnerability reporting", and law enforcement matters are treated in "Law Enforcement Requests". The place where Anthropic keeps these three articles is the Safeguards collection.